**I prefer configuring my tools through environment variables. I believe Claude Code has one that switches on its screen reader rendering. Is that correct, and what value does it take?**

Correct. The variable is `CLAUDE_AX_SCREEN_READER`, and setting it to `1` turns on Claude Code's screen reader mode:

```
CLAUDE_AX_SCREEN_READER=1
```

Screen reader mode is the opt-in option in the Claude Code CLI that renders the interface as plain text for people who use a screen reader. The environment variable is an alternative to the other two methods, which are running `claude --ax-screen-reader` and adding `"axScreenReader": true` to your settings.